Before launching a family-history feature that cross-checks hundreds of parish records, the founder of a genealogy app drafts a pricing sheet. One row reads "fee per background job," and she can't find a number for it.

No such fee exists. Her agent runs on Claude Managed Agents and uses dynamic workflows (beta, header `managed-agents-2026-04-01`): it writes a workflow, a program that runs many agents, and each execution is a workflow run. A run has no price of its own. The tokens its agents use are billed like any other tokens in the session, at the rates of whichever model each agent uses.

She deletes the row and estimates tokens per model instead. Her spending cap needs no separate entry either, because a run's model requests count toward the session's budget. Claude Managed Agents pricing covers all of a session's charges.